A chief of staff at a hospital supply company drafts a monthly all-staff recap that has grown to three pages of paragraphs. Most colleagues see it in a chat window or an inbox, and he wants to know how long such a recap ought to be.

The company newsletter guide in the internal-comms skill, part of Anthropic's anthropics/skills GitHub repository, gives Claude an approximate target: "maybe ~20-25 bullet points long." The guide also names the delivery channels. The newsletter will be sent via Slack and email, so Claude is told to make it consumable for those two places.

Applied to his draft, this means replacing the paragraphs with a bulleted list of roughly 20 to 25 items and checking that it reads easily both as a Slack message and as an email.